**Q: I'd like to call my MCP extension just `websocket-transport`. Is a bare name like that OK?**

Not under SEP-2133, the Model Context Protocol (MCP) extensions proposal created on 2025-01-21. Each extension has a unique extension identifier made of a vendor prefix and a name:

```
{vendor-prefix}/{extension-name}
```

Two identifiers in that shape are:

```
io.modelcontextprotocol/oauth-client-credentials
com.example/websocket-transport
```

The names follow the same rules as MCP `_meta` keys with one difference: for extensions, the prefix is mandatory. A bare `websocket-transport` therefore isn't a valid identifier, while `com.example/websocket-transport` has the required form. Since SEP-2133 is a historical record of the accepted design, confirm the naming rules against the current MCP specification.